**We assumed Claude's batch endpoint is for plain text prompts only. Our requests include images and tool definitions, so are we stuck with regular calls?**

That assumption is wrong. The Claude Message Batches API (`POST /v1/messages/batches`) processes Messages API requests asynchronously, and most Messages API features work inside it, including vision, tools and caching. Your requests with images and tool definitions can go into a batch and be billed at 50% of standard prices. "Most" does leave some exceptions to check for: a batch request can't set `stream`, `speed`, `fallbacks` or `max_tokens: 0`, and it can't use async tools (the wait tool, or `status` on a `tool_result`).